**Troubleshooting docx-js rendering in S&P Global tear sheets**

The S&P Global tear-sheet skill in Anthropic's anthropics/financial-services repository builds Word documents with the docx-js library. Several of its style rules exist to avoid specific rendering faults.

**Symptom: too much white space below section titles.** The cause is a horizontal rule inserted as its own paragraph, which brings its own before and after spacing. The skill's fix is to draw the thin #CCCCCC line as a bottom border on the heading paragraph:

```javascript
paragraph.borders.bottom = { style: BorderStyle.SINGLE, size: 1, color: "CCCCCC" }
```

Neither a separate rule element added with `doc.addParagraph()` nor `thematicBreak` is allowed. The heading takes 12pt of space before it and 0pt after it, and the next content element takes 4pt before it.

**Symptom: black backgrounds in table cells.** Shading set to `SOLID` produces this. The skill requires `ShadingType.CLEAR` every time. With the fill working, a financial table should show a #D6E4F0 header row in bold dark text, body rows alternating between white and #F2F2F2, thin #CCCCCC borders and right-aligned numeric columns. Cell padding is 40 DXA top and bottom and 80 DXA left and right, where 360 DXA equals 0.25 inch.

**Symptom: visual artifacts beside bulleted text.** Left-border accents are the source of this fault, since left-border styling renders inconsistently in docx-js. The skill prohibits such accents on every bullet section. Signature sections are set apart through indentation and differences in text size instead.